Claude Code's adoption at Ramp, a financial operations platform, started as individual experimentation and quickly became a grassroots movement, according to Anthropic's customer story. Austin Ray, Senior Software Engineer at Ramp, explained how it spread: "Engineers would try it on their own and have such a transformative experience that they felt compelled to share with their colleagues." He added that this first experience created enthusiasm that spread further across the organization.